ngrok's request log is the place to look when the claude-quickstarts Slack bridge for Claude Managed Agents logs nothing at all, a symptom meaning Slack isn't reaching the bridge. View it with:

```bash
curl localhost:4040/api/requests/http
```

If the log holds no POSTs to `/slack/events`, either the Slack app's Event Subscriptions settings were not saved or Socket Mode is on.